**Wrapping skill text in XML tags looks purely cosmetic to me. Why bother?**

It does practical work. When a dedicated Agent Skills activation tool encloses its output in tags such as `<skill_content>`, you get three benefits:

1. The model can clearly tell the skill's instructions apart from everything else in the conversation.
2. Your harness can find skill content during context compaction, the step where older messages are truncated or summarized as the context window fills.
3. Files bundled with the skill are surfaced to the model, for example in a `<skill_resources>` list, without being loaded eagerly.

The second point matters over long sessions, because the tags give your compaction logic a way to recognize skill instructions and preserve them.